On Friday afternoon a marketing analyst ran a long query against Snowflake through its HTTP interface and saved the identifier it returned. On Monday he asks for the results with that identifier and gets a `404`.

The results have expired. In the Snowflake SQL API v2, that identifier is the statement handle, and the reference in the snowflake-api skill of Anthropic's claude-tag-plugins repository states that results are retained for 24 hours. After that, `GET /api/v2/statements/{handle}` returns `404`, which is the status for a handle that is unknown or expired.

Nothing recovers the old result from the handle. The only way to reproduce it is to re-run the SQL by submitting it again with `POST /api/v2/statements`, then fetching the new result within its own 24-hour window.